Two network administrators at a publishing house split a list of domain entries between them, and one entry landed on both halves. Kofi, working second, submits his copy to the beta Claude Tag API and receives HTTP 409 with the error code `domain_already_exists`.

A Bundle in Claude Tag holds Bundle Domains, each with a `match` and an `action`. The conflict arises when another Bundle Domain of the same Bundle has the same `match` and the same `action`. The details, of type `BetaDomainAlreadyExistsErrorDetails`, identify the existing one in `domain_id`, an identifier that starts with `apr_`:

```json
{
  "domain_id": "apr_...",
  "error_code": "domain_already_exists"
}
```

From this Kofi learns that his colleague's entry already covers that pair of values. He notes the `apr_` identifier beside the line on his list and moves to the next one.